Halfway through a test run, a support specialist named Rosa sees "Connection refused" and realizes that her skill says nothing about what to do when its link to an outside service fails. The link is an MCP server, which provides Claude with tool access.

Including error handling is one of the best practices for skill instructions in Anthropic's "The Complete Guide to Building Skills for Claude." Its sample is a "Common Issues" section for this very error:

```markdown
## Common Issues

### MCP Connection Failed
If you see "Connection refused":
1. Verify MCP server is running: Check Settings > Extensions
2. Confirm API key is valid
3. Try reconnecting: Settings > Extensions > [Your Service] > Reconnect
```

The sample quotes the message and gives three ordered steps: verify the server is running, confirm the API key, then try reconnecting. Rosa adds a similar section to her `SKILL.md`.